A data engineer at a university library is loading a full quarter of Claude API costs into a warehouse. Her loader works out a new start date after every response, and she worries about skipping or repeating a day.

The legacy Get Cost Report endpoint, `GET /v1/organizations/cost_report`, has its own pagination. Each response includes `has_more`, which says whether more results exist, and `next_page`, a cursor for the following page. She passes that cursor as the `page` query parameter of the next request:

```bash
curl -G https://api.anthropic.com/v1/organizations/cost_report \
    -H 'anthropic-version: 2026-10-21' \
    -H "Authorization: Bearer $ANTHROPIC_API_KEY" \
    -d 'starting_at=2025-07-01T00:00:00Z' \
    -d 'page=page_MjAyNS0wNS0xNFQwMDowMDowMFo='
```

The cursor is opaque, so she sends it back unchanged instead of decoding it. The loop ends when `has_more` is false, at which point `next_page` is `null`. For new integrations, use `GET /v1/organizations/analytics/cost`.